**Q: So I was poking around a test machine after installing Claude Desktop and found a `claude.exe` sitting in the user's profile, making network connections. It isn't inside the app package. Should I be alarmed?**

That matches the agent helper. Claude Desktop on Windows runs Chat conversations, Cowork tasks, and Code sessions through a separate executable named `claude.exe`, which is signed by Anthropic. With the standard installer, the app downloads this helper and places it under each user's profile rather than inside the package, which explains the location you saw. It runs during conversations, tasks, and Code sessions, and it connects to your Claude for Government host.